# Listing the members of a group in the Claude API

The Claude API includes a compliance endpoint called List Compliance Group Members, which answers one question: who belongs to a given group? The request is an HTTP GET:

```
GET /v1/compliance/groups/{group_id}/members
```

Each call concerns exactly one group, and that group is chosen in the URL path. The placeholder `{group_id}` is a path parameter of type string. Its value is the group's tagged ID, such as `rbac_group_abc123`, so a request for that group goes to `/v1/compliance/groups/rbac_group_abc123/members`.

## The response envelope

A successful call returns a JSON object with three fields at the top level. `data` is an array of objects, one per group member. `has_more` is a boolean, and `next_page` is either a string or null. The last two fields support pagination, the practice of delivering a long list across several requests, while `data` carries the membership records themselves.

## The member object

Every entry in `data` has the same four fields: `user_id`, `email`, `created_at` and `updated_at`. Two of them identify the person. `user_id` is the member's user identifier, also written as a tagged ID, for instance `user_01WxYzAbCdEfGhJkMnPqRsTu`. `email` is a string with the member's email address, such as `jane.doe@example.com`. The remaining two fields are timestamps that describe the membership.

Tagged IDs therefore appear on both sides of the exchange: a group's tagged ID goes into the path, and the tagged IDs of that group's users come back in `data`.